Marketplaces in Cowork, the catalogs or Git repositories from which plugins are installed, have three default limits. The marketplace repository archive is limited to 512 MB. The number of marketplaces that you can add is 25. Each marketplace that you add is limited to 1,000 plugins.